**There are two IDs in the URL for setting Claude workspace rate limits. What goes in each? I assumed the second one was some ID belonging to the workspace.**

The second one belongs to the organization. The Set Workspace Rate Limits endpoint in the Claude API's beta organization reference has this path:

```
POST /v1/organizations/workspaces/{workspace_id}/rate_limits/{rate_limit_id}
```

Both path parameters are strings. `workspace_id` is the ID of the workspace whose limits you want to change. `rate_limit_id` is the `id` of the organization's rate-limit entry that you are setting overrides for. Put together, the first says which workspace gets the override and the second says which organization rate-limit entry the override relates to.